Richpanel's helpdesk is used, according to the company, for several kinds of order and subscription requests. Its Claude marketplace listing names order tracking and "where is my order" questions; returns, exchanges and refunds; and subscription changes, pauses and cancellation saves. The list also includes order edits, with address changes and size and color swaps given as the examples.